**`BetaMessageContentParam`: content type for beta user and assistant messages (Claude API, TypeScript)**

`BetaMessageContentParam` types the content of a user or assistant message in the beta namespace of `@anthropic-ai/sdk` v1, which sends Claude API version `2026-10-21`. Use it in place of the indexed type `BetaMessageParam["content"]`, which now includes `undefined` because a beta system message may leave `content` out. The same gap appears at the value level: after strings are ruled out with `typeof message.content === "string"`, the content may still be `undefined`. Test for an array directly:

```typescript
const types = Array.isArray(message.content) ? message.content.map((block) => block.type) : [];
```